**Q: Just want humans vs. service accounts vs. keys, not every individual identity. Possible?**

Yes. Group by `actor_type` on the Claude API's beta usage analytics endpoint:

```
GET /v1/organizations/analytics/usage?starting_at=2026-03-01T00:00:00Z&group_by[]=actor_type
```

Each row's `group.actor_type` names the kind of identity the usage is attributed to. The four values are `api_actor`, `federated_actor`, `service_account_actor` and `user_actor`. The field is populated only when `actor_type` is in `group_by[]`. If you also group by `actor`, which breaks usage out per identity, `group.actor_type` matches `actor.type` whenever `actor` is set. To restrict the report to particular kinds of identity, the `actor_types[]` filter accepts the same four values.